Weeks after a veterinary clinic chain unhooked its Amazon S3 bucket from the last workspace behind a Claude-based staff scheduling helper, the bucket still appears in the Claude Console as **Draining**. The developer wants Anthropic to be finished with it for good.

This bucket is customer-owned storage for Enterprise Frontier Safeguards (EFS), a Claude Platform feature in beta. **Draining** means that a workspace once used the bucket and none does now, and the status never clears by waiting. Deleting the bucket's storage destination is what ends Anthropic's use of it.

The delete is permanent, so the developer should be sure that the clinic chain won't want this destination back. Eligibility is also limited. On Claude Platform, the delete is allowed only when Anthropic's records show that the organization uses Claude for internal tools alone. On Claude Platform on AWS, a destination that a workspace has used can't be deleted.